**If the MCP Inspector needs a token, how come reloading without the query string still works? Where does the page get it from?**

The browser app of the MCP Inspector web client checks three sources for the session token, the per-launch secret that guards the backend's `/api/*` routes, and takes them in this priority order:

1. `window.__INSPECTOR_API_TOKEN__`, which gets injected into `index.html` on every page load.
2. The `?MCP_INSPECTOR_API_TOKEN=...` query string, which is the form the launcher's printed URL uses.
3. `sessionStorage`, the backstop.

The first source explains what you saw. Since the token is injected each time the page loads, reloading the bare URL or opening a bookmark keeps working even without the query parameter.